Both connections are open and both handshakes succeeded, yet a freelance programmer building a meeting note-taker sees no audio arriving. He suspects that he skipped a step.

The missing piece is the Client Ready message, described in the RTMS lifecycle guide of the partner-built Zoom plugin (anthropics/knowledge-work-plugins). RTMS streams Zoom media using two WebSockets, signaling and media. The client first waits on the media socket for a handshake response of `msg_type: 4` with `status_code === 0`. It then announces readiness with `msg_type: 7` and the `rtms_stream_id`. That message goes out on the signaling socket, even though the success response arrived on the media socket.

```javascript
mediaWs.on('message', (data) => {
  const msg = JSON.parse(data);
  if (msg.msg_type === 4 && msg.status_code === 0) {
    signalingWs.send(JSON.stringify({
      msg_type: 7,                  // Client ready
      rtms_stream_id: streamId
    }));
  }
});
```

In the guide's flow, media data follows this step.